A support-desk vendor moved its traffic to a new account and now replays stored Claude Fable 5.2 conversations from there. An engineer suspects that the model's earlier reasoning is being discarded, but all requests succeed and the logs show nothing.

Thinking blocks from Claude Fable 5.2 and Claude Mythos 5.2 work only in the account that produced them or a linked account. The API drops blocks that another account sends. A beta header makes those drops visible:

```text
thinking-binding-controls-2026-08-01
```

With it, the response lists each dropped block in `input_transformations`, marked as follows:

```text
reason: "organization_binding_mismatch"
```

The engineer can add the header and log every entry with that reason. This reporting works on the Claude API and on Claude Models on Google Cloud (Google managed). The request still succeeds when blocks are dropped.